**Q: Building a mock OTLP receiver for tests. What do Claude API span deliveries look like on the wire?**

They are OTLP/HTTP requests with protobuf encoding, sent over HTTPS on port 443. Each one carries the first header below, and compressed ones add the second:

```http
User-Agent: Claude-Platform
Content-Encoding: gzip
```

Gzip is the norm, but your receiver should cope with uncompressed bodies too. If it answers a compressed request with `400`, `406`, `415` or `422`, the Claude API sends the same spans again right away without compression. After that, it usually leaves compression off for that destination (the endpoint you registered) for about a day. The resend counts toward the 10-second limit on the whole delivery.